Deep into a retouching session, a photographer tells a photo-editing assistant that the remaining images are for print. The app, running on `claude-opus-5-5`, should now add a rule about print colours and offer an export tool. Its developer's habit is to rewrite the system prompt and the tool list, but the chat has been summarized and still carries Claude's recent thinking.

Rewriting is risky here. After compaction on the Claude API (beta, header `compact-2026-09-04`), the thinking in kept turns, those that follow the compaction block, depends on `system` and `tools` staying the same on a model with preserved thinking. The platform's alternative is to leave both parameters untouched and append the new instruction or tool change to `messages`. A `role: "system"` message directly after the new `user` message can hold it. It must not go before or between the kept turns, where it invalidates every kept thinking block after it.